**Q: If we've already told Claude for Manufacturing what timezone each system uses, what does measuring the clocks add?**

It adds evidence in place of belief. The plugin's `onboarding` skill runs an offset self-check: it cross-correlates a single event recorded in two systems and reports the measured difference as the observed clock skew.

Of the timing facts that `onboarding` establishes, the time-alignment reference of the `root-cause-capa` skill singles out this one as the useful one. In its words, "A declared configuration is what somebody believes; the self-check result is what the clocks actually did." During an investigation, the skill has Claude apply the per-source offset from that self-check when it builds the timeline.